**All three of these paths start with `/v1/messages`, so one IAM grant should handle messages, token counts and batch creation on Claude Platform on AWS, right?**

A shared path prefix doesn't imply a shared permission. Each of these routes maps to its own action:

```text
POST /v1/messages               CreateInference
POST /v1/messages/count_tokens  CountTokens
POST /v1/messages/batches       CreateBatchInference
```

A service that uses all three needs all three actions, each written with the `aws-external-anthropic:` prefix. The split also lets you grant them independently. For example, a tool that only measures prompt length can hold `CountTokens` without being authorized to send a message or create a batch.